**Q: Can one subagent switch models depending on how important the job is, or do I have to maintain two separate definitions?**

A single factory function covers both cases. In the Claude Agent SDK, a function that returns an `AgentDefinition` can vary the prompt and the `model` field by condition. This Python security reviewer keeps the same tools either way, but it uses the `opus` alias for strict reviews, so high-stakes work gets a more capable model, and the `sonnet` alias otherwise:

```python
def create_security_agent(security_level: str) -> AgentDefinition:
    is_strict = security_level == "strict"
    return AgentDefinition(
        description="Security code reviewer",
        prompt=f"You are a {'strict' if is_strict else 'balanced'} security reviewer...",
        tools=["Read", "Grep", "Glob"],
        model="opus" if is_strict else "sonnet",
    )
```

In TypeScript, the model line is `model: isStrict ? "opus" : "sonnet"`.